**Q: When I join a Zoom Video SDK web session that's already going, I only see my own video. I suspect people who were already there don't render automatically. Is that right?**

That's right: existing participants' videos do not auto-render on a mid-session join. The partner-built Zoom plugin's troubleshooting guide (anthropics/knowledge-work-plugins) has the app render them manually after joining. Its function waits 500 ms, loops over `client.getAllUser()`, and attaches video for every user whose `bVideoOn` is true, skipping the current user:

```javascript
async function renderExistingParticipants() {
  await new Promise(resolve => setTimeout(resolve, 500));
  
  const users = client.getAllUser();
  const currentUserId = client.getCurrentUserInfo().userId;
  
  for (const user of users) {
    if (user.bVideoOn && user.userId !== currentUserId) {
      const element = await stream.attachVideo(user.userId, VideoQuality.Video_360P);
      document.getElementById(`video-${user.userId}`).appendChild(element);
    }
  }
}
```